Pauses of 200 ms, then 400 ms, then 800 ms, doubling each time, give the Chromium Embedded Framework (CEF) room to finish starting in Zoom Apps SDK camera mode. This exponential backoff is the Zoom plugin's stated solution to the CEF initialization race. By default five attempts are made, and an error on the final one is thrown to the caller. The plugin, in Anthropic's knowledge-work-plugins repository, wraps the logic in a function called `drawWithRetry`.

```javascript
async function drawWithRetry(drawFn, maxRetries = 5) {
  for (let i = 0; i < maxRetries; i++) {
    try {
      await drawFn();
      return;
    } catch (error) {
      if (i === maxRetries - 1) throw error;
      await new Promise(r => setTimeout(r, 200 * Math.pow(2, i)));
    }
  }
}
```